Identical eval runs can yield two valid savings percentages for a Claude migration, depending on who does the accounting. One program working on a frontier-hard eval saw this with its winning configuration and its old-model baseline. Costed from the harness's records, the reduction was 43%; costed as the Claude API charges for cached tokens, with exact counts taken from the cache breakpoints, it was roughly 40%. Winner and baseline were always priced by the same method, so both results compare like with like. The difference comes from the billing basis: harness token ledger versus API billing.